**Sending or stopping copies of a Workspace's transcripts and cases**

Copies of a Claude API Workspace's transcripts, along with its cases (the safety findings Anthropic makes about those transcripts), can be delivered to an External Storage. Choose `external` and identify the storage with `external_storage_id`. To stop further copies from being made, choose `internal`, which means that no External Storage is used. Both values belong to `transcripts_storage`, found under `inference_data_privacy` in the beta Update Workspace method, and the request must include `efs-2026-10-01` in `anthropic-beta`.